When nothing reaches the Claude API until the user presses submit, a single request has two jobs: it writes the context into the prompt cache and it produces the answer. The user waits through both, and the time spent typing does nothing to shorten that wait. This is the flow of standard prompt caching without speculative caching, which the Claude Cookbook (May 15, 2025) contrasts with speculative prompt caching, where the cache is filled before the question is sent.